**Why Cowork exists: Anthropic's account in its introductory webinar**

Anthropic introduces Cowork in an on-demand webinar titled "The Future of AI at Work: Introducing Cowork". Two Anthropic speakers present it: Boris Cherny, Head of Claude Code, and Mikaela Grace of Applied AI.

The webinar places Cowork at the end of a three-step progression, written as Chat → Code → Cowork. Anthropic summarizes the progression in three sentences: "Chat changed how we get answers. Claude Code transformed how developers build software. Now, Cowork brings that same execution power to everyone." In this framing, the execution power that Claude Code gave developers is what Cowork extends to a general audience. One of the webinar's stated topics is why Cowork exists and what problem it solves, and the evolution from Chat through Code is how Anthropic organizes that topic.

A second idea concerns the term "agentic AI". The webinar promises to explain what the term really means in practice, and it frames the matter as the difference between asking questions and getting work done. Anthropic uses the same contrast to describe the future of AI at work, which it calls one "where Claude doesn't just answer questions, but actually does the work alongside you." The word "alongside" makes the picture a shared one, with Claude and the user both working on the task.